To have an agent catch and repair its own errors during a loop, a prompt can spell out test-driven development (TDD) step by step:

```markdown
Implement feature X following TDD:
1. Write failing tests
2. Implement feature
3. Run tests
4. If any fail, debug and fix
5. Refactor if needed
6. Repeat until all green
7. Output: <promise>COMPLETE</promise>
```

For a task as broad as a complete e-commerce platform, the recommended form is a series of phases that each include tests, such as user authentication, product catalog and shopping cart. The README of Anthropic's Ralph Loop plugin for Claude Code calls these two practices self-correction and incremental goals.